Fast mode pricing applies to any attempt that runs in fast mode under server-side fallback, the Claude API beta that reruns refused requests on another model. A developer who wants a given fallback model charged at standard prices, and accepts standard speed, can choose that per model. The control lives on the model's entry in `fallbacks`: give the `speed` field the value `null`.